A new hire handed a one-line task would ask some questions before beginning, and those questions show what Claude also needs to know. They fall into three groups: the purpose and audience of the work, the shape of the result, and the limits on its content. An app developer using Claude Platform answers these in the prompt, and the three groups of answers are called context, output format, and constraints. Supplying all three is what makes the prompt clear and direct.